**Sessions that an `always_ask` update leaves untouched**

An update to `always_ask`, the policy that makes each call wait for approval, has limits in Claude Managed Agents on Amazon Bedrock (beta). It doesn't reach:

* sessions that already exist
* new sessions that name an older version of the agent
* new sessions that override the agent's tools
* new sessions of a coordinator that lists the agent, until the coordinator is updated to name the new version